A real-estate listings team had spent a year tuning description prompts in the Claude Console, saving each with placeholders for bedrooms and neighborhood and a set of test runs. In July 2026, the developer noticed a banner and asked whether the collection would move over by itself.

A notice dated July 17, 2026 said that the legacy Workbench (platform.claude.com/workbench) was being sunset, with access ending on August 17, 2026. Saved prompts, variables, and evals were not supported in the updated Workbench at platform.claude.com/playground, so the team's collection had no home there.

Exporting was the way to keep it. Users could export any data they wanted from the banner and under **Organizational Settings**. The developer's task was to export the prompts, variables, and evals before August 17, 2026 and store them in the team's own repository.